**Which display fields break a `computer_toolset_20260801` request?**

*We run virtual displays at several sizes, and our config generator stamps width, height and display number onto every computer tool definition. Harmless extras?*

They aren't ignored. On a `computer_toolset_20260801` entry, any one of `display_width_px`, `display_height_px` or `display_number` makes the Claude API return an `invalid_request_error`. Those parameters belong to earlier computer use tool versions, so change the generator to omit them for the toolset.

The toolset has no use for them because coordinates are always expressed in the pixel space of the screenshots that your application returns, with the origin at the top left. If you scale screenshots down before sending them, scale Claude's coordinates back up before applying them to the real display.